A dedicated team is assigned to an agent use case only after it passes two checkpoints: whether the work is agent-shaped and whether it is ready to build. Passing both sends it into Phase 2, called Discover and design. When a use case suits an agent but fails on readiness, Anthropic's forward deployed engineers write down a short list of the changes it needs and place it on the route their December 2026 agent playbook labels "Delay."